Calling Claude Mythos 5.1 through Amazon takes a prefixed model ID, and the prefix depends on which Bedrock offering is in use. A verified organization working with Amazon Bedrock (bedrock-runtime) supplies `global.anthropic.claude-mythos-5-1`. One working with the platform listed simply as Amazon Bedrock supplies the shorter `anthropic.claude-mythos-5-1`. Code ported from the Claude API therefore needs its model string changed to one of these two.